**`validate_repository` and `validate_archive`**

`POST /v1/organizations/plugin_marketplaces/validate_repository` and `POST /v1/organizations/plugin_marketplaces/validate_archive` are two Plugins API endpoints for Claude Enterprise organizations that report what synchronizing plugin marketplace content would do. The first reads a public GitHub repository. The second reads a `.zip` of the marketplace directory that you upload, and it covers the repositories the first cannot read, for example a private one or one hosted somewhere other than GitHub. Neither endpoint connects a marketplace or stores anything.